When SSH remote sessions from Claude Desktop on Windows fail to connect, one cause to check is a `~/.ssh/config` file that the OpenSSH client rejects. The test asks `ssh` to print a host's settings, which it does if the file is acceptable. Sign in as the user, open Command Prompt, and use the client's full path when another `ssh` comes earlier on the `PATH`. The command is `ssh -G` with your host in place of this example:

```
ssh -G build01.corp.example.com
```